Hana maintains a finished, widely used Model Context Protocol (MCP) add-on and wants a new optional field live by Friday. She also plans to ask the protocol's top reviewers to sign off.

SEP-3392 (Extension Lifecycle, created 2026-09-25) changes both parts of her plan. A Stable extension MAY change only by publishing a new revision together with, or after, a new core protocol revision is released as Current. Until then, her field belongs in the extension's `draft/` directory, such as `specification/stable/<name>/draft/`, where proposed changes accumulate and implementers can see them before they take effect.

The sign-off is simpler than she expected. Extension Maintainer approval, meaning a pull request approved by at least one Extension Maintainer who is not its author, is sufficient for a new Stable revision. The Core Maintainers do not review it.